**Q: I'm pretty new to this. I have nested ASM JSON from an instrument and I just want something table-shaped in Python. Does the instrument-data-to-allotrope skill come with any code for that?**

Yes. The flattening guide of the instrument-data-to-allotrope skill, in the bio-research plugin of Anthropic's knowledge-work-plugins repository, includes a Python function named `flatten_asm`. The implementation imports the `json` and `pandas` libraries and begins like this:

```python
import json
import pandas as pd

def flatten_asm(asm_dict, technique="cell-counting"):
```

The first argument, `asm_dict`, is ASM JSON that has already been parsed, and ASM is the hierarchical format being flattened. The second argument, `technique`, is the ASM technique type, and it defaults to `"cell-counting"`. What comes back is a pandas DataFrame with one row per measurement, so a cell-counting document holding two measurements produces two rows.